The GitKraken plugin for Claude comes from the team that also makes GitKraken Desktop, GitLens and the GitKraken CLI. In the plugin's listing in the Claude plugin marketplace, the mention of that team and its three products is followed by the phrase "trusted by over 50 million developers." The figure is the listing's own claim.